The Impact Alliance is a collaborative effort across three leading non-governmental organizations (NGOs), as described by Nayid Orozco of Prosper Global in an interview with Anthropic. It includes Prosper Global, Save the Children, and CARE. Orozco, who is Prosper Global's AI Solutions and Delivery Manager, gave its aim as working in a more connected, efficient, and locally led way.